**My first Claude Platform on AWS call returned a response, but the Usage page is empty. Is tracking broken?**

An empty Usage page right after your first API call is a known situation on Claude Platform on AWS. Usage data can take a few minutes to appear in the Claude Console, so wait a little and look again.

While you wait, you can confirm which organization you're viewing. Signing in through the AWS Console scopes the Claude Console to your Claude Platform on AWS organization, and an **Account managed by AWS** indicator appears in the bottom-left of the sidebar. That organization is separate from any first-party Anthropic organization your company has.